After a few weeks of using Claude to plan lessons, a high school chemistry teacher named Dev decided he disliked the lettering in the app. He started looking for a browser extension that would force a different typeface onto the page.

No extension is needed, because the Claude app has a built-in setting named Interface font that changes the font of its interface. Dev can log in, click his initials or name in the lower left corner, and go to Settings > Appearance. If his account shows the older Settings layout, the place to look is Settings > General. There he finds Interface font and selects Default, Anthropic Sans, System, OpenDyslexic, or Atkinson Hyperlegible Next. A separate setting, Response font, decides whether Claude's responses use that same font.